# Help desk Q&A: Claude Code plugin policy tickets

These answers cover tickets from users whose organization restricts Claude Code plugins through managed settings.

**A user's refusal says `No external marketplaces are allowed.` What does that indicate?**
The line appears within a "Marketplace source is blocked by enterprise policy" message and means that `strictKnownMarketplaces`, the allowlist of marketplace sources, is empty. The user needs to ask the administrator to allow the marketplace.

**We never set `disableCommandPluginSources`. Why did a plugin with a `command` source fail to install?**
Check for `allowManagedHooksOnly`. With `disableCommandPluginSources` unset, that setting alone blocks installs and updates of command-sourced plugins, meaning plugins produced by a command the marketplace declares.

**A developer passed `--plugin-dir`, Claude Code started, and the local copy was ignored. Is this a bug?**
Not if the **Errors** tab in `/plugin` shows `--plugin-dir copy of "<name>" ignored: plugin is locked by managed settings`. When managed settings enable or disable a plugin by name, Claude Code ignores a `--plugin-dir` copy of it so that the flag can't override the policy.

**A ticket says "can't be installed" rather than "cannot be installed". Is it a different problem?**
It's another form of the organization policy block, seen when installing from the `/plugin` panel. Two such forms are:

```text
Plugin "<name>" is blocked by your organization's policy and can't be installed
Can't install "<name>": dependency "<dep>" is blocked by your organization's policy
```

The second names a blocked dependency rather than the requested plugin. Both go to the administrator who manages the policy.